Three starting points are on offer when scaffolding a Claude Agent SDK project: a bare "Hello World" example, a basic agent that includes common features, and an example built around the user's own use case. Just before that choice, the user hears three sample agent types. Code review, security review and SRE fall under coding agents, customer support and content creation under business agents, and a use case the user describes is a custom agent. These menus come from `/new-sdk-app` in Anthropic's agent-sdk-dev plugin.